**The `anthropic-user-profile-id` header**

`anthropic-user-profile-id` is a Claude API request header that attributes a request to the entity a user profile represents. Its value is the profile's `id`. A user profile records an entity that a platform serves, such as an end-user or a company it resells Claude access to. Messages requests, Message Batches requests and token counting requests can send the header.

```
anthropic-user-profile-id: uprof_011CZkZCu8hGbp5mYRQgUmz9
```